**How do I reduce risk detection spend?**

*I administer self-hosted Claude Managed Agents for a team with a lot of agents, and the daily session reviews from risk detection cost more than I'd like. What can I adjust?*

Select fewer agents to review. An administrator chooses which agents risk detection covers, and narrowing that selection is the way to control spend yourself. Every review is a Claude Haiku 5.5 call billed by your server's inference provider, so taking agents out of the selection removes reviews you would otherwise pay for.

To see the effect, look at the **Risk detection** page after a later check finishes, since it shows administrators the last completed check's cost. Separately, checks stop at a daily spend limit of $2,000 USD at list prices.